**How can I tell that GitHub is hooked up properly for Claude Tag?**

Ask Claude in Slack about a repository you granted it. Claude Tag reaches GitHub through the Claude GitHub App, so run this check after the app is installed and repositories are granted. A read request like this one works, with your own organization and repository names in place of the placeholder:

```text
@Claude list the open pull requests in your-org/your-repo and who each one is waiting on
```

The check passes when Claude lists the pull requests. Pick a repository that is among the ones you granted, and ask in a channel of the Slack workspace you paired. Teams that haven't connected GitHub can skip this check.